**Asking questions of an investigation record**

What did a witness say, where do accounts conflict, what is still needed, what is the strongest evidence, and have Upjohn warnings been documented? Those questions correspond to five query types (factual, conflict, coverage, strength, Upjohn), and Claude is instructed to read the entire log before replying to any of them. Simply asking a question about the investigation is enough to begin, and `/employment-legal:investigation-query` does the same. The feature is Mode 3, "Query the log", of the internal-investigation skill in Anthropic's claude-for-legal employment-legal plugin.